A school administrator, Mrs. Okafor, revises a handbook in Word, keeps enrollment figures in Excel, builds board slides in PowerPoint, and writes to parents from Outlook. She asks whether Claude can help with edits inside those files and messages, where the work already is.

Claude for M365 answers her question: it provides in-document editing across Word, Excel, PowerPoint, and Outlook, the four applications she relies on. Anthropic's on-demand webinar "Cowork Workshop: Foundations" covers Claude for M365 as a way to use Cowork wherever work lives. Cowork is what Anthropic calls the mode of Claude that goes beyond chat to delegate real, multi-step work. Mrs. Okafor can learn about it in that one-hour, hands-on session, which pairs it with Claude in Chrome for web apps and dashboards.